**Q: We're on a non-Enterprise plan and heard the Claude Tag API is generally available now. True? And is there any per-request boilerplate?**

It isn't generally available. The Claude Tag API, which changes and audits the settings of Claude Tag (Claude working as a teammate in Slack), is a beta, and only Claude Enterprise organizations can use it. An organization on another plan doesn't have access.

For an Enterprise organization, the boilerplate is one value: every request must carry `experimental-claude-tag-2026-10-21` in its beta header. You only have to add it yourself when you build the HTTP requests on your own. The SDK and the `ant` CLI both send it for you, so calls made through either of them need no extra header code.